Original files uploaded to Claude won't come back when a user downloads their account data, and a saved Personal Finance dashboard isn't part of the download yet either. What does arrive is the user's conversation data, the user data for the account, voice recordings shared with Anthropic, and, apart from some exceptions, saved monthly recaps. That is the scope of a Claude data export, available to individual users on Free, Pro, Max, and Ultra plans.